**Did anyone at Cyera use Claude to keep old published material from going stale?**

Cyera's privacy and GRC analyst did, according to Anthropic's case study of the cybersecurity company. He pointed a Claude agent at his own back catalog. Each time he publishes something new, the agent scans everything he has ever posted in the domain, flags whatever newer policies have invalidated, and opens tickets assigned to him. The main change was in frequency: a cleanup that he had gotten to maybe once a month moved to running every week. The case study presents it as one of the individual workflows that Cyera employees built underneath the team-level ones in sales, legal and marketing.